**Will a Cowork briefing just be a Slack dump, followed by a Notion dump, followed by dashboard numbers?**

No. A daily briefing made in Cowork, Claude's workspace that connects to your tools, is structured and organized by priority. Where information from different platforms relates to the same matter, Claude synthesizes it into a single item. A dashboard alert might report that pipeline velocity is down 15% this week and point to a #sales thread where Maria mentioned two deals slipping to next quarter. A Slack item might note that Lisa tagged you about a vendor contract renewal and connect it to your Notion task due Friday.